**Making sure a scheduled run can open a specific web page**

If a recurring research job in Claude has to read a particular competitor's news page, write that page's address into the task's instructions. An address found through a search or an earlier fetch also qualifies, but an address from anywhere else cannot be fetched. This restriction applies to scheduled tasks, on paid Claude plans, whose approval mode is Manual, and it was noted in the October 27 changelog. Accounts with the legacy message box, which shows **Chat** and **Cowork**, see that mode under the name **Manually approve**.